**My LLM reviewer flags nearly every case in our Claude eval as problematic. What should its prompt look like?**

Tell it to be conservative, and give it the full context for one case. A per-case auditor is one isolated model call per eval case. A prompt that works well begins like this:

```
You are auditing a single case from an evaluation suite. Given the prompt, the reference answer, and a description of how the grader decides pass/fail, flag any of the following. Be conservative - only flag when reasonably confident.

PROMPT:
{prompt}

REFERENCE ANSWER:
{gold}

GRADER BEHAVIOUR:
{grader_description}
```

Three inputs are filled in: the case's prompt, its reference answer and a description of how the grader decides pass or fail. The list of issues to flag follows this opening. Adapt the field names to your eval's schema.